A Claude user on a Free, Pro, Max, or Ultra plan can withdraw access to a shared chat directly from the list of everything they have shared. They go to Settings > Privacy, click "Manage" beside **Shared chats** in **Privacy settings**, and locate the chat in the modal that opens. The option beside it, labeled "Unshare", revokes access to the most recent snapshot shared for that chat.